**Removing a skill through the Claude API**

To get rid of a skill over HTTP, a developer sends a request with the `DELETE` method and puts the skill's ID at the end of the URL path, after `/v1/skills/`. With the ID held in a shell variable, the full address on the Claude API is `https://api.anthropic.com/v1/skills/$SKILL_ID`. This operation is named Delete Skill, and it belongs to the Claude API's beta endpoints.